**Q: Short version, please: what are the standard options for what to lock down in a research project, per Anthropic's bio-research plugin?**

The plugin's Parameter Fixation Strategy reference describes four common strategic choices. In each, one parameter is fixed (it must stay) and two named others float (they could change):

- **Fix the system**, meaning the organism, tissue or cell type: question and tool float.
- **Fix the question**, meaning the biological phenomenon: system and tool float.
- **Fix the tool**, meaning the method or technology: system and question float.
- **Fix the application**, meaning the practical goal: system and tool float.

All four follow the reference's core principle, "Fix one parameter; let the others float."